Last quarter, Ines retyped a signing figure from memory into an offer letter and got it wrong. The approved numbers were in a spreadsheet in her downloads, the template sat on her desktop, and the benefits sheet was buried in email.

A working folder in Claude Cowork gathers those pieces. Ines drags the four files she will use into one folder on her machine:

```
Hiring / Senior-PM-Growth / offers
offer-letter-template.docx
candidate-summary-ARivera.pdf
comp-approval.xlsx
benefits-overview-2026.pdf
```

She then gives Claude access to that folder in the Claude desktop app. Because Claude reads from it, the filled offer and the deck quote her company's real terms. Claude also writes back to the same place, so the filled offer, the email draft, and the HTML deck land beside the files they were built from.